"Why does my agent know my commit style?" Hana, a data scientist, wrote a short Python script that asks an agent to tidy a notebook folder. She configured nothing about instructions, yet the agent follows rules she once wrote for her terminal sessions.

This is the default of the Claude Agent SDK. Leaving out the setting sources option (`setting_sources` in Python, `settingSources` in TypeScript) is equivalent to passing `["user", "project", "local"]`. In that case `query()` reads the same filesystem settings as the Claude Code CLI: user, project, and local settings, CLAUDE.md instruction files, and the skills, agents, and commands in `.claude/`.

If Hana wants fewer sources, she passes an explicit list such as `setting_sources=["project"]`. An empty list turns off all three, although inputs such as managed policy settings and `~/.claude.json` are still read.